**Questions about sharing projects in Claude Enterprise**

*What is a project?*
In Claude, a project is a workspace that has its own context and files. They persist for everyone working in that project.

*What controls whether other members can open it?*
The projects sharing setting does. It decides whether a project that one member builds can be shared with others in the organization, and how far that sharing can go.

*Why would an admin restrict it?*
Sharing a project organization-wide can make sensitive data accessible. This is one form of sprawl, the result of leaving customizations ungoverned. The other forms involve skills, the packaged workflows that Claude loads for a task: tens of near-duplicates can pile up, and untested workflows can spread to teams that assume they were reviewed. Sharing also has real value, since one member's skill can spread a team's workflow in a more uniform and often faster, higher-quality form. Governance aims to keep that spread deliberate.

*What happens to existing public projects when "Public projects" is turned off?*
All of them become private. A member who wasn't added to one of those projects loses access to it.

*Can someone make a new project public afterward?*
No one can while the setting is off.

*Does that end project sharing?*
It doesn't. Members can go on sharing projects with named people or with groups.

*Why do group-sharing options look different in another organization?*
Sharing a project with a group is in beta, so the granularity one organization sees may differ from what another sees.